Amara, a business intelligence developer, is designing a warehouse table for her organization's Claude spend. She needs to know what one record looks like: how much, for what, and over which period.

The Claude API's beta endpoint Get Cost By Dimension (`GET /v1/organizations/analytics/cost`) returns its records in a `data` array. In the example response, each row holds four things: a `cost` object, a `group` object with the row's dimension values, and the timestamps `starting_at` and `ending_at`. This is the example row with `group` shortened to two keys:

```json
{
  "cost": {"amount": "41280.000000", "currency": "USD", "list_amount": "51600.000000", "requests": 128},
  "ending_at": "2026-10-01T00:00:00Z",
  "group": {"model": "claude-opus-5-5", "product": "chat"},
  "starting_at": "2026-09-01T00:00:00Z"
}
```

Amara maps `cost` to measure columns, `group` to dimension columns and the timestamps to the period. A row's `starting_at` is the start of its time bucket when a time-bucket width is set; otherwise it is the requested `starting_at` rounded down to the hour.